"Give me destinations, ports and direction," writes the network administrator at a chain of bookshops. A developer there is letting Claude query private inventory tools through MCP tunnels on Claude Platform, the research preview on the Claude API that reaches Model Context Protocol (MCP) servers inside a network.

The runtime rule concerns cloudflared, Cloudflare's open-source connector. It starts every connection itself, outward to the tunnel edge, so the direction is outbound only. The developer's reply lists:

| Setting | Value |
| --- | --- |
| IPv4 range | `198.41.192.0/19` |
| IPv6 range | `2606:4700:a0::/44` |
| Port | 7844 |
| Protocols | TCP and UDP |

A rule that allows only TCP on 7844 would be incomplete, since UDP is part of the requirement too. The administrator applies the rule to the host where cloudflared runs.